**I set `inference.credentials.assertion.auth.ca_file` on self-hosted Claude Managed Agents. That covers the OAuth token endpoint as well, right?**

No. That setting names the certificate authorities the server trusts for the assertion callback. The token endpoint has its own setting, `inference.credentials.exchange.ca_file`. If both services need your CA bundle, set both:

```yaml
inference:
  credentials:
    assertion:
      auth:
        ca_file: /etc/cma/callback-ca.pem
    exchange:
      ca_file: /etc/cma/token-endpoint-ca.pem
```

Each value is the path of a PEM file of certificate authorities. Both are optional and have no default. They apply only to short-lived model gateway tokens, meaning `inference.credentials.supplier: oauth_exchange`. The environment variables are `CMA_INFERENCE__CREDENTIALS__ASSERTION__AUTH__CA_FILE` and `CMA_INFERENCE__CREDENTIALS__EXCHANGE__CA_FILE`.